Every morning at his desk, Tomás pastes the same paragraph into his chat with Claude: look at today's meetings and tell me what to prepare. He keeps the text in a sticky note and forgets it about twice a week.

A routine in Claude Tag removes the repetition. A routine is standing work that Tomás sets up by telling Claude once, in his direct message (DM) with it, when to post and what to include. He might write, "Each morning, post a prep note for every meeting on my calendar that day, with the open items for each." After that single message, Claude posts the prep notes each morning without another request. The posts continue until Tomás changes or stops the routine, so he should tell Claude when he no longer wants them. The DM requires his own Claude account in the organization.